**S3 as the file store for self-hosted Claude Managed Agents: can I leave the region out?**

Only if `AWS_REGION` is set. The setting `files.store.s3.region` (environment variable `CMA_FILES__STORE__S3__REGION`) holds the bucket's AWS Region and defaults to the value of `AWS_REGION`. Without that variable, the region setting is required.

The other S3 setting is the bucket's name, `files.store.s3.bucket` (`CMA_FILES__STORE__S3__BUCKET`), which has no default.

Both apply only when `files.store.backend` is `s3`, and that backend needs `store.backend: postgres`. Keep credentials out of the server's settings file. The server reads them from environment variables or from the identity that your cloud attaches to the host.